`BashCodeExecutionToolResultBlock` is the block that `CodeExecutionTool20260521Param` returns in the Anthropic Go SDK when Claude runs code with the server-executed code execution tool. It has a sibling, `CodeExecutionToolResultBlock`, which can arrive in its place when another tool in the same request names code execution in its `AllowedCallers`. Web search from `web_search_20260209` onward names it there by default, so a type switch should cover both blocks.

```go
for _, block := range response.Content {
    switch b := block.AsAny().(type) {
    case anthropic.BashCodeExecutionToolResultBlock:
        fmt.Println("bash result type:", b.Content.Type)
    case anthropic.CodeExecutionToolResultBlock:
        fmt.Println("code execution result type:", b.Content.Type)
    }
}
```